Attaching phone numbers to an SMS consent policy in the Zoom Number Management API is done with POST, under the operation ID `AssignPhoneNumbersToConsent`. Unassigning them uses DELETE (`UnassignPhoneNumbersFromConsent`), and seeing which numbers a policy has uses GET (`ListConsentPhoneNumbers`). The Zoom plugin in `anthropics/knowledge-work-plugins` shows that all three operations target one path:

```
/number_management/sms_consent/{consentId}/phone_numbers
```